Lucia runs recording bots for a language school whose Zoom lessons span continents, and the bots sometimes drop out mid-lesson and never return. She needs to decide how hard and how quickly they should try to come back.

Two settings in the Meeting SDK Bot (Linux) guide of the partner-built Zoom plugin, found in anthropics/knowledge-work-plugins, control mid-meeting reconnection. `reconnect_max_attempts` (default 3) caps the number of reconnection tries. The guide advises increasing it for unstable networks or critical meetings and decreasing it for batch processing or cost-sensitive work. `reconnect_base_delay_ms` (default 2000, two seconds) is the initial delay in an exponential backoff. It should go up when network latency is high, as on international connections, and down on a local, low-latency network.

With shaky international links, Lucia raises both. A colleague running cheap batch jobs on a local network would lower both.